The developer of a ski resort trail-conditions bot set an environment variable for verbose output, restarted the program, and saw nothing new in the terminal. They had hoped to watch what goes to Claude and what comes back.

Half the setup is missing. The Anthropic Rust SDK (beta) logs through the `tracing` crate, and seeing each request and response takes two steps. The program needs a subscriber, the component that collects log events and outputs them, and it has to run with the right filter.

Add a subscriber in the code, for example:

```rust
tracing_subscriber::fmt::init();
```

Then run the program with this variable in its environment:

```bash
RUST_LOG=anthropic=debug
```

The trail bot had only the second piece. With both the subscriber and `RUST_LOG=anthropic=debug` in place, the SDK shows every request and response.